**Can tool output be sent with nothing else?**

It can, in one situation on the Claude Messages API. If Claude ended its turn with a response that wasn't empty, a `user` message may consist solely of the finished job's output. If Claude instead called tools, such as a file reader or `wait`, the output joins the message that answers those calls. A server tool call or MCP connector call still lacking its result brings its own rules. In async tools, this delayed output is named a late result.